**`default_config` compared across worker and lead**

`default_config` of `agent_toolset_20260401` differs between the two agents of a Claude Managed Agents (beta) research team. The worker includes `"enabled": False`, which makes its `configs` an allowlist. The lead sets only `permission_policy`, and its `configs` enable `web_fetch` and `web_search` so that it can verify sources itself. In the Python SDK:

```python
# worker
"default_config": {"enabled": False, "permission_policy": {"type": "auto"}},
"configs": [{"name": n, "enabled": True} for n in ("read", "glob", "grep", "web_fetch", "web_search")]

# lead
"default_config": {"permission_policy": {"type": "auto"}},
"configs": [{"name": n, "enabled": True} for n in ("web_fetch", "web_search")]
```